**Q: Good news, signature verification on my Claude ID token finally succeeds! So I can create the session now and call it done?**

One step remains. With Sign in with Claude (in beta), the ES256 or RS256 signature that Anthropic puts on each ID token lets your app check that the token is real. After the signature passes, your app goes on to check the ID token's claims, meaning the values the token carries. That order applies whichever way you got the signature to pass: setting your library or service to ES256, switching your app to RS256 in the Claude Console, or verifying the signature yourself. Verify the signature first, then check the claims.